On a ticket-booking site, the seat list refreshes between the moment Claude reads it and the moment it clicks. The developer expected the platform to notice that the named button had vanished, but the call simply reaches his code.

The browser use tool on the Claude API (`browser_toolset_20260801`) leaves this check to the application. Element references such as `ref_3` are assigned by the executor, the code that runs browser calls, and the API can't detect a stale or unknown one. When the executor no longer recognizes a reference, it returns an error result:

```json
{
  "type": "tool_result",
  "tool_use_id": "toolu_01D7FLrfh4GYq7yT1ULFeyMV",
  "toolset_name": "browser",
  "is_error": true,
  "content": "Error: ref_3 is stale or not found on the current page. Re-read the page to get fresh references."
}
```

Claude then reads the page again and gets fresh references for the updated list.